Fatima maintains an open-source project on GitHub. She copies issue text and pull request diffs out of her browser and pastes them into Claude Code, and long threads make that tedious.

She can refer to them by number instead. The Claude Code prompt library has one example for working an issue end to end:

```text
read issue #312, implement the fix, and run the tests
```

Another reviews a pull request:

```text
review PR #247 and summarize what changed, then list any concerns
```

Both prompts share a requirement. Either the gh CLI, GitHub's command-line tool from cli.github.com, must be authenticated, or GitHub must be added as a claude.ai connector. One of the two is enough. Fatima authenticates the gh CLI, replaces 312 and 247 with numbers from her own repository, and sends the prompts.